The firmware team at a greenhouse-sensor maker lets an agent patch its companion software overnight. They put it on Claude Fable 5.1 and now wonder whether the monthly invoice is buying anything a cheaper model couldn't deliver.

Claude Opus 5.5 is the candidate to test. On Anthropic's SWE-bench Pro subset, with each model at its default effort level, Opus 5.5 cost about a fifth as much per solved task as Fable 5.1: $0.22 USD against $1.19 USD. Their scores matched inside run-to-run noise. One caution applies: both models largely saturate that subset, so it leaves little room to show a gap between them. The team should replay its own patch jobs, especially the hardest tenth, on both models and compare cost per completed task before switching.